No signup and no API key: those are the two requirements that one web search plugin in the Claude marketplace says it leaves out. Its listing sums this up with the single word "keyless." The plugin making that claim is Keenable, which offers web search and clean page extraction to Claude through Keenable's hosted MCP server.